Goldman Sachs 10,000 Small Businesses, which provides practical education for small business owners, was announced as an Anthropic partner at the fall release of Claude for Small Business. Anthropic said the program has helped more than 19,000 entrepreneurs across the United States grow their businesses and create jobs. The two said to be working together, according to Anthropic, are creating a new learning series on applied AI for small businesses.